**The risk table in `/vendor-review`**

In its output template, the `/vendor-review` skill from Anthropic's Operations plugin (anthropics/knowledge-work-plugins) presents vendor risks in a four-column table. Each row names a risk, rates its likelihood as High, Med or Low, rates its impact on the same three-level scale, and lists a mitigation for it.

```markdown
| Risk | Likelihood | Impact | Mitigation |
|---|---|---|---|
| [Risk] | High/Med/Low | High/Med/Low | [Mitigation] |
```